**Pointing the CLI at the new workspace**

Oleg's manager has finished the AWS Marketplace subscription and sent him a workspace ID. Oleg, a mobile developer, has working AWS credentials, but Claude Code still talks to the default Anthropic API.

Environment variables route Claude Code through Claude Platform on AWS, the Anthropic-operated Claude API with AWS authentication, IAM access control, and AWS Marketplace billing:

```bash
export CLAUDE_CODE_USE_ANTHROPIC_AWS=1
export ANTHROPIC_AWS_WORKSPACE_ID=wrkspc_01ABCDEFGHIJKLMN
export AWS_REGION=us-east-1
```

The first line switches the provider. The second identifies the workspace and is required: Claude Code sends its value on every request as the `anthropic-workspace-id` header. Oleg replaces `wrkspc_01ABCDEFGHIJKLMN` with the ID his manager sent, which comes from the AWS-linked organization. The third line sets the AWS region, and `us-east-1` is an example. After he launches `claude`, the startup banner shows `Claude Platform on AWS` when the provider is active.